**Running Claude Code cloud sessions on your organization's servers**

*Q: I've always understood that Claude Code cloud sessions can only run on Anthropic's machines. We already operate our own build fleet and would like to use it. Still impossible?*

That understanding is mistaken. Claude Code has self-hosted environments, which let an organization run cloud sessions on its own infrastructure instead of in an Anthropic-hosted environment.

Every surface that starts a cloud session can route to a self-hosted environment: the Desktop app, the Claude mobile app, claude.ai/code, the terminal with `claude --cloud`, cloud scheduled tasks and Claude Tag. A Claude Tag session there has extra requirements before it can use Claude Tag bundles.

Don't confuse this with Remote Control, which connects the web and mobile interfaces to a session on your own machine and uses no cloud environment.